**Code review: a shared memory module for Managed Agents (Python SDK)**

A pull request adds housekeeping for memory stores, the beta Claude Managed Agents feature that holds agent memory across sessions. The module targets the Claude API, Claude Platform on AWS, and Claude Models on Google Cloud (Anthropic managed). Its core is this listing, where `client` is an already configured Python SDK client:

```python
for memory_store in client.beta.memory_stores.list(include_archived=True):
    print(memory_store.id, memory_store.name, memory_store.archived_at)
```

The description says the team's request wrapper sets beta headers explicitly and will now send both `managed-agents-2026-04-01` and `agent-memory-2026-07-22` on every call.

**Comment 1: the header plan breaks this call.** The loop is fine, but listing stores is a memory store call, and all three target platforms answer that header pair with a 400 error on such calls. They require `agent-memory-2026-07-22` for memory store requests, so the wrapper should swap it in for `managed-agents-2026-04-01` on those requests. Session endpoints keep `managed-agents-2026-04-01`.

**Comment 2: explain the header in the wrapper.** A short comment would help later readers. Beta headers unlock experimental features and new model capabilities before these join the standard API.

**Comment 3: check the deployment targets.** The description mentions self-hosted environments. Sessions on them can't attach memory stores on Claude Platform on AWS, and Claude Models on Google Cloud (Anthropic managed) doesn't support memory stores for such sessions either. Correct headers won't lift these limits, so please state which environments will use the stores.